The edit set of an `anthropic` Python SDK upgrade from 0.x to 1.x is wider than the SDK call sites in application code. Tests are edited too, in a way that keeps them meaningful. Documentation snippets, README examples and notebooks are updated when they sit inside the scope, meaning the files or directories agreed on for the upgrade. Two things are never modified: installed packages and vendored third-party code.